**Q: I assumed the object holding a resource's text in MCP needs `"type": "text"`, just like a text block. Is that right?**

No. You're thinking of `TextContent`, which does require `type: "text"`. The text of a resource uses a different type, `TextResourceContents`, and in the Model Context Protocol (MCP) schema version 2026-07-28 it has no `type` field.

```ts
interface TextResourceContents {
  uri: string;
  mimeType?: string;
  _meta?: MetaObject;
  text: string;
}
```

What it requires is `uri`, the URI of the resource, and `text`, a string holding the item's text. You may add `mimeType`, the resource's MIME type if you know it, and `_meta`, a `MetaObject`. Set `text` only for items that can actually be represented as text.